**Installing Claude Code through a Linux package manager: which channel**

Most Linux users installing Claude Code from system packages are well served by a version that is usually about a week old and that passes over releases with major regressions; that is the `stable` channel. Anyone who wants every release the moment it ships picks `latest`. Both channels are offered by each of the repositories Claude Code publishes: Alpine Linux uses apk, Fedora and RHEL use dnf, and Debian and Ubuntu use apt. The Claude Code release signing key signs them all, so check the key before trusting it.